**My `claude remote-control` terminal says "2 sessions ended while this machine was offline". Can I get them back?**

No, those sessions are gone for good. Claude Code prints this line in the terminal where `claude remote-control` is running:

```text
2 sessions ended while this machine was offline — the environment was cleaned up on the server and can't be resumed.
```

Your machine was serving a Remote Control environment, and it stayed offline long enough that the server cleaned that environment up. Every session inside it ended as a result, and resuming them isn't possible. The number at the start is simply how many sessions were lost, so in your case two of them ended.